**I'm new to Zoom development and I'm working through the Hello World Zoom App in the Zoom plugin. The `.env` file has blanks for a client ID and secret. Where am I supposed to find those?**

Both come from the Zoom Marketplace at marketplace.zoom.us. Open your app there, go to **App Credentials**, and copy the Client ID and the Client Secret into the project's `.env` file. This is the first Marketplace configuration step in the quick start, which belongs to the Zoom plugin in the anthropics/knowledge-work-plugins repository. The two values replace these placeholders:

```ini
ZOOM_APP_CLIENT_ID=your_client_id
ZOOM_APP_CLIENT_SECRET=your_client_secret
```

You need a Zoom Marketplace app of type "Zoom App" before you start, as the quick start lists that among its prerequisites.